A tabletop-miniatures marketplace tuned its listing prompts on `claude-opus-4-7` and isn't ready to retune them. The developer now wants sellers to watch an agent work live and asks whether that forces a move to a newer model. It doesn't: the session event stream of Claude Managed Agents (beta, header `managed-agents-2026-04-01`) supports six Claude 4-series models.

- Opus: `claude-opus-4-8`, `claude-opus-4-7`, `claude-opus-4-6`, `claude-opus-4-5-20251101`
- Sonnet: `claude-sonnet-4-6`
- Haiku: `claude-haiku-4-5-20251001`

Since `claude-opus-4-7` is among them, the marketplace can keep its model and stream session events. Two of the IDs carry a date suffix, `claude-opus-4-5-20251101` and `claude-haiku-4-5-20251001`, and `claude-sonnet-4-6` is the only 4-series Sonnet that the feature supports.